**Q: Does Anthropic have a structured place to learn Claude, or do I have to piece it together myself?**

There is a course catalog at Claude Academy, found at academy.claude.com/courses. Its courses cover working with AI, building with Claude, and the Model Context Protocol (MCP). The catalog is sorted into five groups:

- "Start your journey"
- "Learn the products"
- "Become AI fluent"
- "AI Fluency, for your world"
- "Build with the API"

As a rough guide to what sits where, Claude 101 is under "Start your journey", the two MCP courses are under "Learn the products", and "Building with the Claude API" is under "Build with the API".